Where should the filters, the diagram and the copyable text go on a single-page architecture explorer? A front-end engineer building one can follow the layout in the code map template of the playground skill, part of the Playground plugin in Anthropic's claude-plugins-official repository. The left side is a controls panel holding view presets, layer toggles and connection type filters, and below them a list of the user's comments, headed with a count as "Comments (n):", each with a delete button. On the right sits an SVG canvas showing nodes and connections, with zoom controls and a legend in the bottom-left corner. Beneath the canvas is the prompt output area with a "Copy Prompt" button, which lets the user take the generated text back to Claude.